**Embeddings need their original text**

An embedding is just an array of numbers, with no direct meaning to humans. For that reason, a RAG (retrieval-augmented generation) system must be able to retrieve the original text along with every embedding it stores. A search returns the most similar embeddings, but the actual text is what shows what was found and what gets used in generating responses. The Claude Academy course "Claude with Google Cloud's Vertex AI" follows this rule in its Python RAG implementation by saving each chunk's text alongside its vector.